Before any drafting starts, the `brief-section-drafter` skill in the litigation-legal plugin of Anthropic's claude-for-legal repository has Claude ask: "Is this for a written submission or oral argument?" The skill regards the two as different crafts. For a written submission it calls for thoroughness, which means covering the points, developing the authority and anticipating the responses.